# Configuration review: a gateway entry for Claude Desktop on 3P

A colleague proposes this `inferenceModels` entry for Claude Desktop on third-party (3P). The gateway alias routes to Claude Sonnet 5, and the goal is to cap effort at the level that the picker calls **Extra**.

```json
{
  "inferenceModels": [
    {
      "name": "acme-claude-sonnet-4.6",
      "behavesAs": "sonnet",
      "maxEffort": "extra"
    }
  ]
}
```

**`name`:** The ID carries a model version, and that version wins over `behavesAs`, the field that names the Claude model behind an ID. Sessions would treat the alias as Claude Sonnet 4.6, just as they would `acme-claude-sonnet-4-6`. An alias that routes to a different model needs an ID without a version. The dot is a second problem: devices before Claude Desktop 4.16336.0 take this ID for Claude Sonnet 4 and send no effort level. If the alias really routed to Claude Sonnet 4.6, it should use hyphens until every device runs 4.16336.0 or later.

**`behavesAs`:** `sonnet` is a family name, and the field needs a full model ID. A diagnostic report would list `behavesAs dropped: not an accepted value` under `Parse errors` in `managed-config.txt`.

**`maxEffort`:** **Extra** is the picker's label for `xhigh`. The accepted values are `low`, `medium`, `high`, `xhigh` and `max`, and an unrecognized value caps the model at low. A wrong cap reaches far: the **Effort** control hides higher levels in the Claude and Code tabs, and in Code sessions the cap also limits Claude Code's own settings, such as `CLAUDE_CODE_EFFORT_LEVEL` or `/effort`.

The corrected entry uses an unversioned alias:

```json
{
  "inferenceModels": [
    {
      "name": "acme-claude-sonnet",
      "behavesAs": "claude-sonnet-5",
      "maxEffort": "xhigh"
    }
  ]
}
```